A freelance web developer wants a warning that depends on which file is being edited, judged by where it sits and what it is called. She knows the regular expression she would use but not how to tell the rule what to test it against.

The hookify plugin in anthropics/claude-plugins-official shows the shape in its example rule `warn-sensitive-files`. The rule has exactly one condition, written as an item under `conditions` in the YAML frontmatter, and that item has three keys:

```yaml
conditions:
  - field: file_path
    operator: regex_match
    pattern: \.env$|\.env\.|credentials|secrets
```

The key `field: file_path` names the thing being tested, which is the path of the file. The key `operator: regex_match` makes the test a regular expression match. The key `pattern` supplies the expression itself, here `\.env$|\.env\.|credentials|secrets`. She can keep the first two keys as they are and put her own expression under `pattern`.